**PostHog plugin for Claude Code**

The PostHog plugin, listed in the Claude plugin marketplace on claude.com, connects Claude Code directly to a user's PostHog analytics platform. With the plugin in place, a developer can reach PostHog analytics, feature flags, experiments, error tracking and insights from the AI coding tool. The connection is to the user's own PostHog platform, so requests made in Claude Code concern that user's PostHog data.